**Do I have to send a `thinking` field at all?**

*Trimming my request JSON. If I delete `thinking`, what happens? I call several Opus and Sonnet versions.*

In the Claude Messages API, the outcome depends on the model:

| Model | Result of omitting `thinking` |
| --- | --- |
| Claude Opus 5, Opus 5.5, Opus 5.6, Sonnet 5.6 | Adaptive thinking runs |
| Claude Opus 4.8, Opus 4.7 | No thinking |

For the first group, leaving the field out is equivalent to sending this:

```json
"thinking": {"type": "adaptive"}
```

You can safely delete that line for those four models. For Opus 4.8 and Opus 4.7, keep it if you want thinking, because removing it turns thinking off.